The event-handling example in the Zoom plugin's WebSockets reference, written for a partner-built Claude plugin, attaches a sample action to six events. `meeting.created` notifies a calendar service, `meeting.started` sets the meeting status to `'in_progress'`, and `meeting.ended` sets it to `'completed'` and calculates attendance. `meeting.participant_joined` tracks attendance, `recording.completed` downloads `payload.object.recording_files`, and `user.created` sends a welcome email.

```javascript
'meeting.ended': (payload) => {
  console.log(`Meeting ended: ${payload.object.uuid}`);
  updateMeetingStatus(payload.object.id, 'completed');
  calculateAttendance(payload.object);
},
```